Name ID is the field in the Google Workspace SAML configuration for Claude that determines the email sent at login. It is found under SAML → Service provider details in the app settings and is separate from the attribute mapping section, so an admin must check both. It should be set to Basic Information → Primary email. If it points to a custom schema field or an alias, it may send a different value than SCIM, causing an email mismatch on Claude Enterprise plans and Console organizations that use SCIM provisioning.